**Q: Before I edit business hours or a closure set in Zoom Contact Center, I'd like to see which flows and queues go with it. Is there an API call for that?**

There are four, all GET requests in the Operating Hours tag of the Zoom Contact Center API. Append `/flows` or `/queues` to the path of the business hours or closure set in question. For business hours, the operations are `listBusinessHourFlows` and `listBusinessHourQueues`, and they take a `businessHourId`. For a closure set, they are `listClosureSetFlows` and `listClosureSetQueues`, and they take a `closureSetId`.

```
GET /contact_center/business_hours/{businessHourId}/flows
GET /contact_center/business_hours/{businessHourId}/queues
GET /contact_center/closures/{closureSetId}/flows
GET /contact_center/closures/{closureSetId}/queues
```